**Q: Hardest part of legal AI, according to EvenUp?**

Emre Yamangil, Principal Machine Learning Engineer at EvenUp, located the difficulty in staying accurate at scale while keeping the price affordable. In Anthropic's customer case study on the personal injury legal AI company, he said: "Getting one case right is easy. Getting the hundred-thousandth case right at a cost a firm can actually afford is the hard part." Firms using EvenUp's Claude-based platform had resolved more than 200,000 cases, according to the study. To manage the cost side, EvenUp tracks the cost of every task and reads each page of a record the most affordable way it can.